**How many actors fit in one Claude for Government audit event request?**

A collector filtering on a long list of actors should put no more than 135 values of `actor_ids[]` in a single request, a figure that holds when no other filter is repeated. The Claude for Government Compliance API caps URL length at 8 KiB and the number of query parameters at 256. A request that exceeds either cap gets the status code `414`.